**Finding a feature's file in the srt repository**

Network filtering in Anthropic's `sandbox-runtime` repository is done by two files in `src/sandbox/`: `http-proxy.ts` for HTTP/HTTPS and `socks-proxy.ts` for SOCKS5. Validation uses the Zod schemas in `sandbox-schemas.ts`, violation tracking is in `sandbox-violation-store.ts`, and the main manager is `sandbox-manager.ts`. Platform code is split three ways: `linux-sandbox-utils.ts` for bubblewrap, `macos-sandbox-utils.ts` for sandbox-exec and `windows-sandbox-utils.ts` for srt-win. Outside that folder, the command-line entrypoint is `src/cli.ts`, the library's exports are in `src/index.ts`, and debug logging, the settings reader, platform detection and command execution sit in `src/utils/`. Together these files make up the Anthropic Sandbox Runtime (srt).